A data analyst loads records from Claude Managed Agents on Amazon Bedrock into a warehouse for a weekly report. She has been keeping her own flag for which execution threads within a session were put away, and her loader crashes when one of the date columns arrives empty.

The session thread object in the beta Managed Agents API on Amazon Bedrock has three date-time strings. `archived_at` records when the thread was archived and is null if the thread is not archived. `created_at` records when the thread was created, and `updated_at` records its last update.

```json
{
  "archived_at": null,
  "created_at": "2026-03-15T10:00:00Z",
  "updated_at": "2026-03-15T10:00:00Z"
}
```

She makes the `archived_at` column nullable and drops her flag, since a date in that field already marks an archived thread.